Anthropic's Rust SDK for the Claude API comes without a tool runner, the beta helper that runs tools when Claude calls them, handles the request/response cycle and manages conversation state. That helper is available for Python, TypeScript, C#, Go, Java, PHP and Ruby. A Rust developer who uses tools writes the manual loop instead, meaning that the application's own code handles tool calls, tool results and the conversation.